**Identifying the backend that served a model in the TypeScript Agent SDK**

Values such as `gateway`, `mantle`, `anthropicAws`, `foundry`, `vertex`, `bedrock` and `firstParty` tell an application which API backend handled a given model. In the Claude Agent SDK for TypeScript, this information travels with the per-model usage statistics in result messages, whose type is `ModelUsage`. From Claude Code v2.1.218 onward, it is found in the optional `provider` field.

```typescript
function servedByBedrock(usage: ModelUsage): boolean {
  return usage.provider === "bedrock";
}
```